`X-Session-Id` is the request header that carries identity in the examples of Anthropic's anthropics/commerce-agents repository. A storefront session begins with `POST /api/session`, which names a profile from `data/users.json`. A merchant session binds to the one merchant that the process serves. From then on, each request carries only the session id in this header, and the routes read the principal (the profile or merchant behind the session) from it.